Telling Claude only what a tool does leaves out the circumstances in which the tool should be called. A well-written Claude API tool definition spells those circumstances out, with wording like "Call this when the user asks about current prices or recent events". That guidance belongs in the tool's `description`, because Claude relies on this field when deciding whether to use the tool. Detailed, prescriptive text there is the recommended practice.